Photos of damaged parcels pass through a courier's claims assistant, built on Claude Platform by an outside developer. The courier holds its own bucket and asks whether the role that wipes media files could also open them or add new ones.

It can do neither. The media-erasure role in the Enterprise Frontier Safeguards (EFS) Terraform setup file for Amazon S3 has two statements. `ListMediaVersions` allows `s3:ListBucketVersions`, and `HardDeleteMediaVersions` deletes versions permanently:

```hcl
Sid      = "HardDeleteMediaVersions"
Effect   = "Allow"
Action   = "s3:DeleteObjectVersion"
Resource = ["${local.bucket_arn}/media/*", "${local.bucket_arn}/safeguards-data/media/*"]
```

Both are confined to `media/*` and `safeguards-data/media/*`. The policy contains no object reads, no object writes and no KMS actions. The developer can point to the published file for review, while the courier runs only the file from the **Connect storage** dialog box.